The claude-api skill is open source at anthropics/skills. Any coding agent can bundle it to give its users expertise around the Claude API, and Anthropic points it out to those building tools where developers write Claude API code. Anthropic's bundling guide walks through the setup in about 20 lines of CI (continuous integration), and Anthropic says the skill stays current automatically.